**Briefing: What CodeWords Takes On, and Its Service and Workflow Tools**

*Subject.* CodeWords is a plugin that can be added to Claude from its page in the Claude marketplace, claude.com/marketplace/plugins/codewords. It is listed there under the line "Build AI agents and automations by chatting."

*The listing's claim.* According to that page, a user can build, deploy, and run automation workflows and websites without leaving the conversation. The user's part is to describe the thing to be automated or built. The code is then written by CodeWords, which the listing says also connects the user's services, deploys to the cloud, and schedules runs.

*Tools for services.* Seven of the plugin's tools form a service group. Three of them pair a verb directly with the word "service": `edit_service`, `validate_service`, and `deploy_service`. A fourth is `view_service_code`. Two more refer to implementations, `list_service_implementations` and `set_active_implementation`, and the seventh is `list_user_services`.

*Tools for workflows.* Another five tools carry "workflow" in their names. The plugin provides `run_workflow` and `cancel_workflow`, along with three tools that share a `get_` prefix: `get_workflow_logs`, `get_workflow_output`, and `get_workflow_requests`.

*How the names relate to the claim.* Two verbs from the listing's phrase "build, deploy, and run" reappear in these tool names. "Deploy" appears in `deploy_service`, and "run" appears in `run_workflow`. Together, the service and workflow groups make up 12 of the 20 tools that the CodeWords plugin provides to Claude.